**`content_block_delta` events for code execution input**

`content_block_delta` is the Claude API stream event that delivers the input of a code execution sub-tool, such as a Bash command, piece by piece. Its `delta` has the type `input_json_delta` and holds partial JSON. These events come after a `content_block_start` has opened the `server_tool_use` block and supplied its `id` and `name`.

```sse
event: content_block_start
data: {"type": "content_block_start", "index": 1, "content_block": {"type": "server_tool_use", "id": "srvtoolu_xyz789", "name": "bash_code_execution"}}

event: content_block_delta
data: {"type": "content_block_delta", "index": 1, "delta": {"type": "input_json_delta", "partial_json": "{\"command\": \"python analyze.py\"}"}}
```